`GatewayTimeoutError` (Python and TypeScript) and `AnthropicGatewayTimeoutException` (C#) both represent status 504 in the Claude SDKs. Six more pairs follow the same naming pattern:

- `BadRequestError` / `AnthropicBadRequestException`: 400
- `NotFoundError` / `AnthropicNotFoundException`: 404
- `ConflictError` / `AnthropicConflictException`: 409
- `ContentTooLargeError` / `AnthropicContentTooLargeException`: 413
- `RateLimitError` / `AnthropicRateLimitException`: 429
- `OverloadedError` / `AnthropicOverloadedException`: 529

In each pair, the C# name adds `Anthropic` at the front and ends in `Exception` where the other ends in `Error`.